**Watching or converting a `.yuv` file from a Zoom meeting**

To turn raw video captured with the Zoom Meeting SDK for Linux into an MP4, or simply to view it, the Zoom plugin's guide uses ffmpeg and ffplay:

```bash
ffmpeg -video_size 640x360 -pixel_format yuv420p -f rawvideo -i video.yuv -c:v libx264 output.mp4
ffplay -video_size 640x360 -pixel_format yuv420p -f rawvideo video.yuv
```

The frame's width and height, which should be checked against the output filename, go in `-video_size WxH`. The planar I420/YUV420 layout is selected by `-pixel_format yuv420p`. The absence of a container is signalled by `-f rawvideo`.